**Diagnosing a `prefix_binding_mismatch` entry**

`prefix_binding_mismatch` is a `reason` value in the `input_transformations` array, which Claude API responses include when you send the beta header `thinking-binding-controls-2026-08-01`. On a model with preserved thinking, such as `claude-opus-5-6`, it marks a thinking block whose preceding content differs from what the block recorded. To locate the difference, take the first entry's `path`. Compare `system`, `tools`, and `messages` up to that position with the conversation as it stood when Claude produced that block. If the array lists every thinking block, examine `system` and `tools` first.